Halfway through an incident review, a DevOps assistant on `claude-opus-5-5` writes "Checking the deploy log," calls a log-reading tool, gets the result, drafts two paragraphs of analysis, and then refuses. Its developer plans to let a second model finish and wants to know what that model will have read.

The requests enable Resumable Messages, a Claude API beta (header `resumption-2026-10-08`) that lets another model take over a refused turn, by a retry with the resumption token or by server-side fallback. The visibility rule depends on position. Text from the refused output reaches the model taking over only if a tool result comes after that text.

Here "Checking the deploy log" is visible, because the log result follows it. The two analysis paragraphs have no tool result after them, so the second model doesn't see them and starts that text again after the `fallback` block.